**Sorting a greenhouse agent's tools by risk before writing code**

A commercial greenhouse wants an agent on Claude Managed Agents that answers growers while long jobs run. Its tools read sensors, generate reports, push new firmware to the irrigation controllers, and pay the fertilizer supplier. The developer plans to add safety thinking after the prototype works.

Async tools (beta, select models) provide the responsiveness, through `async_tools` set to `{"type": "enabled"}` at session creation. Safe use of the feature should be considered before building, and Anthropic's guide "Use async tools safely" is meant to be read at that point.

It matters most when a tool takes a risky step, such as a deploy or a payment, or when the application relies on approvals. The firmware push and supplier payment fall in that group. One relevant behavior is that a stop halts the agent but usually leaves its scripts open.